A developer at a meal-kit subscription company has a script that sends a support ticket to the Claude API and gets back the customer's intent. It works when she runs it by hand, but real tickets still sit in one shared queue until a person sorts them.

Her next step is an architecture decision: how the Claude-based routing script fits into the company's larger ticket routing system. There are two ways to integrate it. With the push-based approach, the support ticket system sends a webhook event to her routing service, which classifies the ticket's intent and routes it. With the pull-based approach, her code fetches the latest tickets on a schedule and routes them at pull time. Both require wrapping the script in a service, so she plans that work now and checks which APIs her ticketing system provides before choosing.